A nightly reporting job that calls Claude through Amazon Bedrock ran in a bare container with no AWS region configured. It logged a warning that nobody read and carried on. The morning after its dependencies moved to version 1 of the Anthropic Python SDK, the on-call engineer finds it stopped at startup with a `ValueError`.

On `0.x`, the Bedrock clients `AnthropicBedrock` and `AsyncAnthropicBedrock` logged a warning and silently fell back to `us-east-1` when no AWS region could be found. In version 1 they raise a `ValueError` at construction time instead. To keep the region the job was implicitly using, she states it:

```python
# Before: implicitly us-east-1 if nothing was configured
client = AnthropicBedrock()

# After
client = AnthropicBedrock(aws_region="us-east-1")
```

She could also leave the code alone and export `AWS_REGION` in the container, or configure a region in the AWS profile.